The order of precedence in Claude Tag settles a request that several domain entries (allow or block rules for hosts) or credentials match. A channel's Bundles come ahead of its workspace's Bundles, and at the same level a block entry wins. As a result, a channel's Bundle can allow a host that its workspace's Bundle blocks, so every Bundle must be checked to keep a host blocked everywhere. The Claude Tag API for these entries is in beta and limited to Claude Enterprise organizations.